**Telling "no escape" from "deadline unknown"**

A missing notification deadline in the claude-for-manufacturing quality register can mean that nothing escaped, or that parts reached a customer but the contractual window is unknown. Both leave the deadline field null, so a second field is set to true in the latter case, where no window could be computed. In Anthropic's quality register record contract, the deadline field is `escape_clock`, taken from the nonconformance report's `notification_deadline`, and the boolean flag is `escape_clock_unknown`. The skill `ncr-writeup` produces both.